**Can old artifacts be deleted automatically?**

*Our Claude Code users publish lots of one-off pages to claude.ai. I'd like unshared drafts to expire on a different schedule from the pages people sent to teammates. Possible?*

On Enterprise plans, yes. Artifacts, the interactive pages Claude Code publishes from a session, can be given a retention policy that sets how long they are kept before automatic deletion. An Owner sets it under **Organization settings > Data and privacy** in claude.ai. You can choose separate retention periods for two groups: artifacts that are still private to their author, and artifacts that have been shared. That split matches your drafts and your shared pages.